Which tunnel tokens may your forward proxy read? Answer that before running a Claude Enterprise MCP tunnel through a proxy that intercepts TLS. If the setup token is acceptable and the connect token must stay hidden, the matching choice is "Exempt the tunnel client." If you trust the proxy with the setup token and the connect token together, "Inspect all connections" is available. Without that trust in the proxy, don't inspect all connections.